Ingrid builds software for a film post-production shop where some tool calls take a long time. Editors want to know whether the agent can carry on and answer them during that wait.

The beta Managed Agents Sessions API on the Claude platform has an async tools setting that governs this. `BetaManagedAgentsSessionAsyncTools` states whether the agent can keep working and respond to messages while its tool calls run. Its two listed variants are `BetaManagedAgentsSessionAsyncToolsEnabled` and `BetaManagedAgentsSessionAsyncToolsDisabled`. A matching params type, `BetaManagedAgentsSessionAsyncToolsParams`, has the variants `BetaManagedAgentsSessionAsyncToolsEnabledParams` and `BetaManagedAgentsSessionAsyncToolsDisabledParams`.

One warning affects Ingrid's parsing code. `BetaManagedAgentsSessionAsyncTools` is an open union, so clients must tolerate unknown variants. She adds a fallback branch so that a variant other than Enabled or Disabled doesn't crash her client.